Up to 4 hours of autonomous research goes into finding potential acquirers when the investment bank OffDeal hands the job to a long-running agent. During that run, the agent covers 10 different sourcing methods, checks findings against one another and keeps refining the search recursively. It is built on the Claude Agent SDK, and the banking expertise it applies comes from a modular set of instructions that OffDeal created: its buyer sourcing skill.